**The six status badges of the TRES balance validation report, compared**

Rows in the discrepancy report of the `tres-asset-balance-validation` skill (TRES Finance plugin for Claude Code) carry status badges. Three of them grade the delta, meaning the percentage difference between the amount in TRES and the amount in DeBank. The other three describe where an asset was found or what kind of asset it is.

| Badge | Color | Hex | Meaning |
|---|---|---|---|
| Match | Green | `#22c55e` | Delta below 1% |
| Minor | Orange | `#f59e0b` | Delta of 1–10% |
| Major | Red | `#ef4444` | Delta above 10% |
| Missing | Grey | `#6b7280` | In TRES, not found in DeBank |
| Untracked | Blue | `#3b82f6` | In DeBank, not tracked in TRES |
| Position | Purple | `#a855f7` | DeFi position token, with or without TRES data |

Missing and Untracked are mirror images. Missing reports an asset that only TRES holds, and Untracked reports an asset that only DeBank shows.

Position differs from the rest because it can be combined with a grade. When a DeFi position row has a TRES match, it displays the purple `POSITION` badge together with `MATCH`, `MINOR` or `MAJOR`, so the row states both what the token is and how closely the amounts agree.

The hex value `#a855f7` has a second use. Every position asset row must have a purple dot of that color, a CSS circle of 8px, beside the asset name so that positions are instantly recognizable. The skill has Claude draw it as a pure CSS shape and forbids emojis and inline SVGs, since some viewers may fail to render them.